**Q: Our app runs Claude behind the scenes with prompts we write. Nobody who uses it can prompt the model at all. Same EFS onboarding as for a chat product?**

No. Enterprise Frontier Safeguards (EFS) has a separate set of rules for products whose users can't prompt the model, and this situation counts as a special case that changes onboarding. A platform, meaning a company that serves Claude to its own end customers from a Google Cloud project, follows those rules when it onboards end customers to such a product on Claude Models on Google Cloud (Google managed). Look up the rules for those products before you start the standard onboarding steps. EFS is in beta, which Google Cloud labels Preview.